**The habit I learned for self-hosted Claude Managed Agents upgrades is to touch only the new release's files. I assume the dispatcher's new proxy settings on Kubernetes follow that too?**

They're an exception. Changing only the new release's files is the default, but when you upgrade from 0.16.0 or earlier and change the dispatcher's proxy or address, any dispatcher settings belong in the sandbox values files of both releases.

Apply them with the chart of the release that is running, and resolve any `.spec.replicas` conflict that comes up. Do this only after you have stopped the dispatcher and its sandboxes and a session read through the new proxy or address has returned `200`. The dispatcher can delete sessions' files if its proxy or `ANTHROPIC_BASE_URL` changes while it runs.